An engineering manager is asked to approve work on shrinking an agent's conversation history, and he wants measured numbers on how much room such cleanup can recover.

One recorded example is the Claude Cookbook's research-agent run (March 20, 2026), which used three Claude API features together: tool-result clearing, compaction and the memory tool. At turn 5, clearing (the `clear_tool_uses_20250919` edit, which drops old tool output) removed 2 tool results and freed about 81,993 tokens. Compaction (the `compact_20260112` edit) then replaced the prior turns with a summary of about 2,839 tokens. Context stood at 169,938 tokens at turn 4 and at 4,901 tokens at turn 6.

The run passed the betas `context-management-2025-06-27` and `compact-2026-01-12`, with triggers of 200,000 and 180,000 input tokens that were tuned for demo visibility. The savings have a cost: cleared results must be re-fetched if needed, and a summary may lose obscure specifics.